**Questions and Answers: What Was Built on Lazy AI?**

*What is Lazy AI?*
It is a platform for creating web applications from conversational prompts, with Claude powering its code generation. Anthropic's case study of the company names Claude 3.5 Sonnet as the model that it integrated.

*What kinds of applications did people make with it?*
The case study describes a diverse set, ranging from WhatsApp reminder bots to AI image generators and custom search engines.

*Did the company rely on its own product?*
Yes. Lazy AI used its platform to build and maintain its website and its internal tools. Co-Founder & CEO Peter Szalontay said, "I've built personal projects and even a large part of Lazy AI was built on Lazy AI!"

*Is the platform only for individual developers?*
According to the case study, the impact extends to entire organizations. Business teams can use Lazy AI to modify and tailor systems to their needs without relying heavily on engineering resources. Szalontay offered his own experience: "As a product manager, I didn't have time to relearn how to code. Now I'm able to independently prototype my software projects without bugging our engineers."

*Who did Lazy AI say could use it?*
Szalontay's claim was broad: "Today, we've made it possible for anyone to create and deploy full stack web applications."

*What direction did the company describe for its future?*
Szalontay said that Lazy AI was "leading the way towards more creative coding experiences, more powerful LLM abilities and community features that make building software fun for all." LLM stands for large language model.